The attestation is the part of user profile creation that a platform leaves out when an end customer doesn't use Enterprise Frontier Safeguards (EFS) on Amazon Bedrock. The profile itself is still created. Here, a platform is a company that serves Claude to its own customers through Bedrock, and a user profile is what identifies each of those end customers to Anthropic. Once the profile exists, the platform sends its ID with that customer's requests and names no project.